Porting a call to Claude in Amazon Bedrock (the `bedrock-mantle` endpoint) between C# and Go changes both the send method and the way the client is built. Go sends with `client.Messages.New(...)`, while C# sends with `client.Messages.Create(...)`. The Go client, returned along with an error, comes from `bedrock.NewMantleClient(context.Background(), bedrock.MantleClientConfig{AWSRegion: "us-east-1"})`. The C# client comes from `Anthropic.Bedrock` and is constructed with `new AnthropicBedrockMantleClient(new() { AwsRegion = "us-east-1" })`.